**How to handle failures in a job that deletes projects and files through the Compliance API**

Suppose a job works through a queue of projects and files and sends a delete request for each one to the Claude Compliance API. Four kinds of failure call for four different responses.

1. **403 Forbidden: stop and find the cause.** Sending the same request again does not help. The general fix is to create a key that carries the missing scope, or to use the right type of key, and then resend. A project or file delete has one more possible cause: the organization's settings may have refused the delete. Check for that before concluding that the key is at fault.

2. **404 Not Found: usually drop the item.** When the message names a resource, that resource has usually been deleted or never existed, and it should come off the queue. Some 404 responses mean something else, so read the message before discarding the item.

3. **409 Conflict: change the state first.** The request clashes with the resource's current state. Clear the conflict, for example by detaching child resources, and retry only after that is done.

4. **502, 503, 504 or 529: back off, with checks.** These statuses are transient, and the normal treatment is a retry with exponential backoff, meaning a longer wait after each failed attempt. Do not retry when the `x-should-retry` response header is `false`. The general rule also has three exceptions: a delete that was not run, local sessions that are temporarily unavailable, and Security posture errors. The first of these bears directly on a delete job.

Only the fourth group belongs in an automatic backoff loop. A 403 or a 409 needs a change before the next attempt.